Effort on Claude Opus 5.5 trades pass rate for cost, and `medium` is the model's default level. On Anthropic's internal coding benchmark of 134 repository tasks on Claude Managed Agents, Claude Opus 5.5 working alone at `medium` passed 72.1% of attempts at $4.78 USD per attempt. At `low` it passed 63.0% at $1.84 USD per attempt. The lower setting therefore cost 62% less and passed 9.1 percentage points fewer attempts.